A travel planning service resends refused requests to another Claude model and includes a credit token with the retry. One afternoon the logs show that the Claude API turned down the token. The developer's code has no branch for that outcome, so the traveler sees a failure where an itinerary should be.

This situation is a rejected fallback credit retry: a retry after a refusal carried a credit token, and the API rejected that token. The recovery pattern on Claude Platform is to step down through simpler retries. For the travel service, that means adding a sequence of attempts after the rejection, each one simpler than the attempt before it, so that a rejected token does not end the effort to answer. The pattern carries one constraint: the recovery should take place without running server tools twice.